Grace leads a game studio's tooling team. She can list the studio's access groups from Terraform, and she now wants to see which roles each group holds and, if possible, attach another role from the same code.

Only the first half is possible here. The Anthropic Terraform provider, a public beta, offers the `anthropic_rbac_groups` data source, where each RBAC Group in `items` has `role_ids`, a List of String containing the RBAC Role IDs attached to that group:

```hcl
data "anthropic_rbac_groups" "all" {}

output "roles_by_group" {
  value = { for g in data.anthropic_rbac_groups.all.items : g.id => g.role_ids }
}
```

Role attachment is managed in the admin settings and is read-only on this API. To give a group another role, Grace makes the change in the admin settings.